Hannah, an HR coordinator, had Claude build her a plugin for onboarding plans. On the first real hire, the plan skipped the equipment request and arrived as paragraphs when she needed a checklist. She wonders whether she has to start over.

A Claude plugin, which is a group of files that teaches Claude a specific job, is refined through real work. When she runs a skill (one of the plugin's workflows) and something is off, she tells Claude what it is: a missing step, criteria that need adjusting, or the wrong output format. Claude can update the plugin, and she then has to save it again. Looking through the files after Claude builds them can also help her spot gaps early, before a new hire's plan exposes them. Plugins are available on the Pro, Max, Ultra, Team and Enterprise plans.